A historical society has scanned nine hundred letters and wants names, places, and dates pulled from each, then merged into one index. Its volunteer developer wrote a script that starts agent sessions in batches and stitches the output together, and it breaks often.

Dynamic workflows in Claude Managed Agents are meant for work with many pieces, such as reviewing hundreds of documents. The agent writes a workflow, a program that runs many agents in phases and combines their results, and the server runs it in the background. The feature was released in beta on October 9, 2026, under the `managed-agents-2026-04-01` beta header.

The developer turns it on by setting the agent's `multiagent` field to this value:

```json
{"type": "multiagent_20261001", "workflows": {"type": "enabled"}}
```